A front-end developer on a recruiting platform isn't sure which release of Zoom's browser meeting package the project has installed, and she may need either the newest one or one exact release.

For the Zoom Meeting Web SDK installed through npm, the SDK Upgrade Guide in the partner-built Zoom plugin (in Anthropic's knowledge-work-plugins GitHub repository) gives three commands. `npm list` reports the current version, `npm update` moves to the latest, and `npm install` with a version number installs a specific release, with 2.18.0 as the guide's example:

```bash
# Check current version
npm list @zoom/meetingsdk

# Update to latest
npm update @zoom/meetingsdk

# Or specific version
npm install @zoom/meetingsdk@2.18.0
```

The package name in each command is `@zoom/meetingsdk`. The guide says to check the official Zoom changelog at https://developers.zoom.us/changelog/ before running any upgrade.